Noor is a mobile developer preparing a redesigned checkout for a grocery app. Her team manages feature switches in PostHog, and she needs to add one for the checkout, look over the existing ones, and retire those that nobody uses. She wonders whether she can do it while working with Claude.

These switches are feature flags, and the Claude marketplace listing for the PostHog connector says that users can control them. It lists five feature flag tools:

```
create-feature-flag
feature-flag-get-definition
feature-flag-get-all
update-feature-flag
delete-feature-flag
```

By name, `create-feature-flag` matches the new checkout flag. `feature-flag-get-all` and `feature-flag-get-definition` match her review, `update-feature-flag` matches later changes, and `delete-feature-flag` matches the retirements. The naming follows two patterns. The create, update, and delete tools put the verb first, and the two get tools start with `feature-flag-`.